**Our HTTP client attaches `fast-mode-2026-02-01` to every call. Must we strip it out before pointing at Claude Fable 5.2?**

On the Claude API, there's no rush: requests that still carry the `fast-mode-2026-02-01` beta header keep working. The header simply isn't needed for fast mode on Claude Fable 5.2, so you can leave it out of new code and clean up the client when convenient.

In Messages API requests on the Claude API, the setting that turns fast mode on is `speed: "fast"`. That setting needs more care than the header. Remove it in Claude Managed Agents and wherever fast mode isn't listed for the model. In Claude in Microsoft Foundry, omit `speed` and call a `claude-fable-5-2-fast` deployment.